To keep one computer use or browser use member out of the tools Claude receives in a Messages API request, disable it under its name in the toolset's `configs`. Removal from the list does not end your handler's job. Since your application runs every call for these client toolsets, it needs a branch for a call that names the disabled member anyway, and that branch answers with an error `tool_result`.